# Tool Calls Versus Web Fetches in Connector Discovery

Two of the searches in the build-connector skill, part of Anthropic's Small Business plugin, come in pairs: a dedicated tool when it is available, and a `WebFetch` of a public address when it is not. The two fallbacks differ in how much they can be trusted.

| | MCP Registry search | Zapier search |
|---|---|---|
| Preferred tool | `SearchMcpRegistry` | `discover_zapier_actions` |
| Availability | Some hosts expose it natively | Normally present, since the plugin declares the Zapier MCP in `.mcp.json` |
| Fallback address | `https://registry.modelcontextprotocol.io/v0.1/servers?search=<exact product name>` | `zapier.com/apps/<product-slug>/integrations.md` |
| What the fallback gives | The same underlying data | Lower-confidence evidence |

The registry search starts after `ToolSearch` has found no connector for the tool. Its fallback is a public, no-auth API with the same data behind it as the native tool.

On the Zapier side, Claude is told to locate `discover_zapier_actions`, Zapier's own app and action discovery tool, through `ToolSearch` and to run it with the exact product name. The fallback applies when the Zapier MCP isn't installed or can't be reached, and the page to fetch is the markdown mirror, not the HTML page. It confirms that the app exists on Zapier without showing which specific trigger or action is available. That detail has to be confirmed once the MCP connection is available.

If it is still unclear which Zapier surface to use, the skill points to `zapier.com/llms.txt` and `zapier.com/.well-known/ai-catalog.json`. These are Zapier's own machine-readable indexes of its discovery surfaces, namely MCP, SDK and the app directory. They show where to look and do not perform searches themselves.